# Decision guide: responding to Claude Code Managed Settings API errors

The beta Claude Code Managed Settings API defines five error codes. Four use HTTP 400 and one uses HTTP 404. Each error includes a `details` object whose type matches the error and which holds the same `error_code`. For example, a `BetaCMEKFeatureUnsupportedErrorDetails` object has this shape:

```json
{ "error_code": "cmek_feature_unsupported" }
```

**Is the status 404?** The code is `rbac_group_managed_settings_not_found`, and it says that the RBAC Group in question has no Claude Code managed settings.

**Is the code `cmek_feature_unsupported`?** This 400 error means that the stored settings document currently cannot be read or replaced. If the settings are still needed, contact support. If they are not, delete the group's settings or clear the default.

**Is the code `rbac_group_order_limit_exceeded`?** The RBAC Group order is full, holding the most groups allowed. Another group's settings must be deleted first. The status is 400.

**Is the code `settings_document_limit_exceeded`?** The organization has as many settings documents as its limit allows, and unused documents count toward that limit. This error is also a 400. There are three ways to make room:

- An owner removes unused documents in claude.ai.
- A group's settings are deleted, which frees a document if nothing else uses it.
- The default settings are cleared, under the same condition.

All three stop working once the organization has also reached its settings history limit, the cap on stored versions of its settings documents.

**Is the code `settings_history_limit_exceeded`?** That cap has been reached. The status is 400, and the organization has to contact support.